How long a Claude request actually takes is shaped by three things: the length of the prompt, the length of the output and the thinking effort. The choice of model matters too. Within the current lineup, the Fastest label belongs to Claude Haiku 5.5 and the Fast label to Claude Sonnet 5.6, while Moderate covers both Claude Opus 5.6 and Claude Fable 5.2. Anthropic calls this relative ranking comparative latency.